**Session creation returns 400 after a retirement date**

A 400 error from `POST /v1/sessions` after a model's retirement date can point to the agent version being used. In the Claude Managed Agents beta, a retired model blocks session creation in either role, as the agent's own model or as the model of the advisor that the agent consults. Updating the agent addresses it, with any wanted model settings sent again, since a switch to a new model resets omitted ones. Code that pins an agent version also has to change its pin to the new version.